# Design note: controlling what a Claude Code plugin eval run can use

Our plugin ships a `github` MCP server and an eval suite run with `claude plugin eval`. This note records how we set the environment of each run.

**Built-in tools.** Some cases must be solved without the `Agent` tool. Dropping it from a case's `allowed_tools` is not enough, because Claude can call it regardless. Those cases name it in their `disallowed_tools` field. When a tool must be absent from every case, we pass its exact name to `--disallow-tools`. Removing built-in tools this way requires Claude Code v2.1.299 or later.

**MCP calls.** The `--mocks` option has two modes:

| Setting | Behavior |
| :- | :- |
| `--mocks record` (default) | MCP tool calls are answered from mocks, and agent-mock answers are saved for replay |
| `--mocks record` plus `--allow-real-servers` | Real servers also start, for those servers that have no mock |
| `--mocks off` | Mocks are ignored and the plugin's real MCP servers start |

Routine runs stay on the default. Starting a real server is only half the work, since its tools must also be granted by name:

```bash
claude plugin eval . --mocks off --allow-tools "mcp__plugin_my-plugin_github__*"
```

**Scaffold scripts.** A case's `scaffold_script` runs only when `--scaffold` is passed; the flag is off by default. Our suite command includes it whenever the selected cases depend on their scripts.

**Inspection.** `--keep-temp`, also off by default, preserves the sandbox directory of every run and prints its path. We add it when debugging what Claude produced and omit it otherwise.